**`OTEL_METRICS_EXPORTER`, `OTEL_LOGS_EXPORTER`, `OTEL_TRACES_EXPORTER`**

These three variables are the exporter selectors that the Claude apps gateway pushes to Claude Code clients when `telemetry.forward_to` and `listen.public_url` are both set in `gateway.yaml`. Each one is `otlp` if at least one `forward_to` destination enables that signal, and `none` otherwise. Before Claude Code v2.1.265 on the gateway server, the gateway pushed all three as `otlp`, including for signals that no destination had opted into.